**Plain customers: standard retention, no special programs. Profiles needed or not?** Claude API, small SaaS.

**Answer:** It depends on what Anthropic has told you. A user profile lets Anthropic tell one end customer's requests apart from the rest of your organization's traffic. For end customers who don't get zero data retention (ZDR) from you on certain models and don't use an Anthropic program through your platform, profiles are required if Anthropic has told you that your platform must use them.

If no such message has reached you, or you aren't sure about one part of your product, ask your account team rather than guessing. Without an account team, ask Anthropic support.